Capital IQ Financials and earnings call transcripts can be queried from Claude in natural language by customers of Claude for Financial Services. The provider behind that data, and more besides, is S&P Global, which Claude reaches through a connector built on the Model Context Protocol (MCP). A firm that wants this material must hold a valid license for the provider in addition to Claude for Financial Services.